A new operations hire keeps reading about a group of Claude Code machines under a name that no longer appears anywhere, and she wonders whether it was renamed. She can check the Compliance API feed, `GET /v1/compliance/activities`, for `claude_code_runner_pool_updated` activities. One is recorded when the settings of a self-hosted runner pool are updated. It carries `runner_pool_id`, which identifies the pool (for example "ccpool_01HX..."), and `display_name`, the pool's name after the update. The optional `previous_display_name` holds the name from before. That field is absent in two cases: when the name did not change, and when the earlier value was unavailable. A missing `previous_display_name` therefore does not prove that the pool kept its name.

```
GET /v1/compliance/activities?activity_types[]=claude_code_runner_pool_updated
```